**I've got my list of repetitive tasks. What should I record about each one before deciding whether AI belongs there?**

The automation audit in Claude Academy's AI Fluency for Small Businesses course has you note four things per task:

1. How often it occurs: daily, weekly or monthly.
2. How long it takes each time.
3. Whether the response or process is mostly standardized, or varies significantly from case to case.
4. What the consequence is if the task is done imperfectly.

With generating invoices, for example, you would write down how frequently you do it, the time each round takes, how similar one invoice is to the next, and what happens when one contains a mistake.